A museum's digital team keeps a change log for the agents that write exhibit captions. After a rollback, they compare it with what the server shows: an agent that they archived on the 12th is no longer archived, and an environment edit from the 14th has disappeared. Their backup dates from the 10th.

This is the expected result of a database restore in self-hosted Claude Managed Agents. Agents, environments, vault credentials and sessions all return to the state they had in the backup. Changes made afterward are missing, so the team repeats each one. They archive the caption agent again and redo the environment edit.

The time for this work is while the old server runs alone, before the sandboxes start. The team connects a client to that server and works down the change log, entry by entry, from the date of the backup.